Once a team has picked a reference implementation from Anthropic's commerce agent blueprint, the next step is to begin building on it. Anthropic supplies a tool for that step, which brings the blueprint and the selected implementation into Claude Code so that work can start there. It can be found in the same repo as the blueprint, and it is the blueprint's Claude Code plugin.